The OnePay integration for Claude, which connects Claude to a user's OnePay accounts, lists 20 tools on its Claude marketplace page. All of them follow one naming pattern, since each name begins with the prefix `get_`. Two examples are `get_user_accounts` and `get_account_features`. The list runs in alphabetical order, with `get_account_features` first and `get_user_accounts` last.